# Comparison: progress signals in an app that calls several Claude models

An app that routes Claude API requests to different models cannot assume one streaming behavior for thinking. Two things vary: when summary text appears, and when token estimates are available.

The `display` value decides what `thinking_delta` events carry, and its values are `"summarized"`, `"omitted"`, `"updates"` and `"titles"`. Token estimates are in beta. A request opts in with the `thinking-token-count-2026-05-13` beta header, and its `thinking_delta` events gain an `estimated_tokens` field that indicates how much reasoning has taken place.

| `display` | Estimates on Claude Opus 5.6 and Claude Sonnet 5.6 | Estimates on other models |
| --- | --- | --- |
| `"summarized"` | Yes | No |
| `"omitted"` | Yes | Yes |
| `"updates"` | Yes | Yes |
| `"titles"` | Yes | Yes |

The single "No" matters for routing. Suppose an app sends the header with `display: "summarized"` to both Claude Sonnet 5.6 and Claude Opus 4.8. Its token counter moves for Claude Sonnet 5.6 and gets no values from Claude Opus 4.8, which falls under "other models". Any other `display` value brings estimates from both.

Summary timing is the second difference. Claude Opus 5.6 and Claude Sonnet 5.6 release each `thinking` block's summary after that block's reasoning is complete, and nothing in the request can make it stream sooner. A summary therefore cannot serve as a live indicator on them.

That leaves two live signals for these models, each answering its own question. For "what is Claude working on?", replace summaries with thinking titles through `display: "titles"`. For "how much has Claude thought?", stream the beta estimates.